**Q: My embedding search understands paraphrased questions nicely, but it sometimes misses an exact function name. I've already added context to my chunks. What else can I try?**

Try Contextual BM25 hybrid search, from the Claude Cookbook contextual retrieval guide (September 13, 2024). It combines semantic (embedding) search with BM25, a keyword ranking algorithm, and reduces retrieval failures beyond what contextual embeddings achieve alone. The two methods cover each other's gaps. Semantic search captures conceptual similarity and paraphrases but can miss exact keyword matches, which is what you're seeing. BM25 catches exact terminology, function names and specific phrases, though it lacks semantic understanding. The hybrid runs both searches and merges their results with Reciprocal Rank Fusion.